Priya manages a pet supply store and finds long chat messages hard to scan when she needs to see which products run out first. The inventory-planner skill in Anthropic's small-business plugin has Claude render the buy list as an HTML artifact, using the house artifact style defined in `../../shared/artifact-style.md`.

The artifact has four elements. A stockout table is sorted by stockout date and uses mono tabular-nums numerals. Urgency status pills label items as order now, order soon, fine, or past the point of no return, the last meaning that lead time exceeds days of cover. A reorder panel shows quantities and dollar totals. A slow-movers section shows the cash tied up in items that are not selling.

Priya still gets the chat summary alongside it. The skill describes the artifact as "the full picture, not the only one."